**Q: I administer a self-hosted environment for Claude Code on the web. How do I find which machine a session is on, and whether our runners are current enough for a model?**

Claude Code 2.1.334 added something for each. In your sessions on self-hosted environments, `/status` now shows the environment and machine names and their IDs, with a copy button for each ID. For runner versions, look at the self-hosted environment's admin details: a warning appears there when some runners are too old for a model. The warning names the model and the minimum Claude Code version, so you can tell which version those runners fall short of.